**With `gcp_base_url` set, does the Claude add-in for Office send Google login through our gateway too? And does the request format change?**

Neither changes. Each user still signs in with Google, and sign-in and token refresh keep going to `accounts.google.com` and `oauth2.googleapis.com`. The add-in also retains the Vertex AI request format.

What moves is the destination of model requests. Instead of `https://<region>-aiplatform.googleapis.com/v1/...`, every request goes to:

```
<gcp_base_url>/projects/<project>/locations/<region>/publishers/anthropic/models/<model>:rawPredict
```

Streaming responses use the same path ending in `:streamRawPredict`. Your gateway therefore needs to handle both suffixes.